A logistics software team wants one Claude agent to split freight audits among several others working in parallel. Before planning the build, the lead developer needs to know where that can run, how mature it is, and whether a different model would get them a non-beta version.

The fitting feature is multiagent orchestration in Claude Managed Agents, which lets one agent coordinate others, each with its own isolated context. It is in beta on every model, so the choice of model doesn't alter its status. Requests need this beta header value:

```text
managed-agents-2026-04-01
```

Four platforms offer it, all in beta: the Claude API, Claude Platform on AWS, Claude Models on Google Cloud (Anthropic managed), and Amazon Bedrock. Bedrock comes with a restriction to weigh early. There the `multiagent` block accepts only the `coordinator` type, and neither `multiagent_20261001` nor advisor models are available.